A pathology lab manager faces a knot she can't write down: a staining problem that might be the reagent, the new technician's timing, or the instrument, all mixed up with a looming deadline. Each attempt to type it out for Claude ends in a deleted paragraph.

For a tangled problem like this, the Claude Academy course AI Fluency for Scientists (beta) recommends talking it through out loud and asking Claude to play back what it heard. She clicks the microphone button in the chat, speaks, and presses Enter to send the resulting text. One caution comes with the habit. Speech is messier than typing, so she should check what Claude did with what she said, comparing its playback with what she meant about the reagent, the timing and the instrument.